An `errored` result carrying an `invalid_request_error` is what the Claude API records for a message batch request that was marked for a customer to pay. That marking comes from Linked billing, a beta feature of Claude Platform OAuth through which a customer's Claude organization covers usage in your product. Since Message Batches don't support billing a customer, the request is refused. The cost doesn't fall back to your organization, and the customer isn't charged either: nobody is billed for that request.